When an Opus model (for example `claude-opus-4-7`) running a task consults its advisor model too rarely on your workload, two instructions can be added to its system prompt. One asks for a consult on design, architecture and risk questions, and the other, the "Hard rule", makes an advisor call mandatory ahead of the first state-changing action. Together these paragraphs form Anthropic's Opus checkpoint for the advisor tool, a beta Claude API feature.